**Permissions in the JupiterOne connector for Claude**

The JupiterOne connector acts under the permissions that its user already holds. Its listing in the Claude marketplace puts it this way: "Every action runs with your existing JupiterOne user permissions." The statement covers every action of the connector, which includes running J1QL queries against the asset inventory, triaging active alerts, creating detection rules and building dashboards.